# Worked example: a pull request dashboard that collects feedback

Mara is on a Team plan and wants a dashboard of open pull requests that her colleagues can critique. She uses a Claude Code artifact, a live page published from her session to claude.ai.

She has a GitHub connector in her claude.ai account and a local MCP server in `.mcp.json`. The published page can call the first but not the second; the local server could only supply data while Claude builds the page. Connector calls need Claude Code v2.1.209 or later. She names the connector and the data she wants:

```text
Build a dashboard artifact of our open pull requests that pulls the live list through my GitHub connector when the page loads.
```

The next morning she reopens the page. It appears at once with the earlier list and then updates, because connector responses are cached in the viewer's browser and replaced once fresh results come in. Beyond fetching on load, such a page can refresh on an interval or through a refresh control.

To gather feedback, Mara opens the share dialog and assigns three colleagues in her organization the **Commenter** role. Having Claude read and reply to their comments requires Claude Code v2.1.221 or later.

Later she shares the dashboard publicly, which an Owner controls on Team and Enterprise plans. People who have nothing but the public link neither see the comments nor can add any. Her colleagues' existing threads stay on the artifact, and Mara and the artifact's editors can keep reading and replying to them.